A property-management company keeps its tenant records in an old desktop program with no programmatic interface. A developer there maintains brittle scripts that click fixed screen positions, and she wants a model to operate the program by looking at the screen. The rest of her stack already runs on Claude Sonnet 5.

Computer use on Claude Platform fits this job, and Claude Sonnet 5 supports it. Two identifiers apply to this model: the `computer_toolset_20260801` toolset and the `computer_20251124` tool version. She can build on either one, taking care to copy the identifier exactly. For the screen images that she sends, Claude Sonnet 5 handles a range of resolutions up to 2576px / 3.75MP, and Anthropic's internal computer use testing found that 1080p balances performance and cost well.